**My batch is created. How do I know when it's done?**

*First time using Message Batches with Claude in PHP, so sorry if this is basic! I called `create()` and got a `$batch` back. Do I read the answers right away, or wait somehow?*

You wait by polling, which means asking for the batch's current state repeatedly. With the Claude API PHP SDK, call `$client->messages->batches->retrieve($batch->id)` and look at `processingStatus` on what it returns. Keep checking until that value is `'ended'`.

```php
while ($client->messages->batches->retrieve($batch->id)->processingStatus !== 'ended') {
    sleep(30); // example pause between checks
}
```

The 30-second pause is only an illustration. After the status reaches `'ended'`, read the output with `$client->messages->batches->resultsStream($batch->id)`.